# `does not let a cloud session write into a folder that Windows or PowerShell runs code from`

A Claude Code message with this text reports a blocked write. The target was a folder from which Windows or PowerShell runs code, and a cloud session isn't allowed to write there. The message names a computer, and the way to proceed is to make the change yourself on that computer.